**Q: If I already set up a weekly report with the report-builder skill in Anthropic's Small Business plugin, saying "run the weekly one" should skip the setup questions. Is that right?**

A: Yes, provided a definition exists. The skill tells Claude to look for one before anything else, in `reference/saved_reports.md` and in a `report-definitions.md` file in the working directory. That second file is where definitions are saved when the skill folder isn't writable.

When the owner says "same report as last time," says "run the weekly one," or names a report that already has a definition, the skill skips straight to pulling the data. It calls re-interviewing someone about a report they already defined the fastest way to make the skill feel broken. If nothing matches, it goes on to build a new spec.